**Q: I keep my company's books in Zoho Books and saw it turn up in the Claude marketplace. What is that plugin actually for?**

The Zoho Books plugin, listed in the Claude marketplace on claude.com, is described in one line: "Connect MCP to Zoho Books for automated billing and finance workflows." Its purpose, then, is automating billing and finance work against Zoho Books through an MCP connection. It does this by providing a set of named tools, each tied to a kind of record. Examples include `list_invoices`, `get_expense`, `create_purchase_order` and `update_tax`. The listing also advises using plugins only from developers you trust, since Anthropic does not control which tools developers make available.